"Be clear and direct," Anthropic's prompting principle for current Claude models including Claude 4.6 and later models and Claude Haiku 4.5, offers a mental model and a test. The mental model is to think of Claude as a brilliant but new employee who lacks context on your norms and workflows, so a more precise explanation produces a better result. The key test is to hand the prompt to a colleague with minimal context on the task and ask them to follow it. Whatever would confuse that colleague will confuse Claude too.